# Design note: how role-based mobile restrictions combine in Claude Enterprise

Claude Enterprise plans can limit Claude Mobile apps for selected people by attaching a restriction to a custom role. Two rules work in opposite directions, and a role design has to account for both.

**Access adds up.** A new custom role starts with every capability, connector, and model the organization allows, and access accumulates across a user's custom roles. A role created only to carry a restriction therefore also grants access, unless the unwanted items are turned off before it is saved.

**The strictest restriction wins.** When the organization's Mobile app restriction setting and a user's custom roles disagree, the most restrictive option applies. One restricting role blocks the person, and no role can relax what the organization has set.

**Setup sequence.** Create or open the role in Organization settings > Roles, select an option on the Restrictions tab, and click "Save." Assign the role to a group and add people to the group. Finally, set each person's role to Custom on the Members page, after which their custom roles are their only access.

**Who can undo it.** Anyone able to manage roles can remove a role's restriction, including one that covers themselves. Additions and removals are recorded:

| Change | Audit log | Compliance API |
|---|---|---|
| Added | `org_role_permission_added` | `rbac_role_permission_added` |
| Removed | `org_role_permission_removed` | `rbac_role_permission_removed` |

The action field of these events shows the restriction in both places. Block unmanaged apps appears as `taint_public_mobile_apps_blocked`. Block all mobile apps appears as that value and also `taint_managed_mobile_apps_blocked`.